**Troubleshooting: "Session not found" when opening a Managed Agents trace link**

*Symptom.* Your code created a Claude Managed Agents session without error and printed an Anthropic Console link containing `/workspaces/default/agents/sessions/`. Opening it shows "Session not found".

*Likely cause.* The session belongs to a workspace other than the organization's Default workspace. Trace links are tied to a workspace, namely the one the API key belongs to, and `default` is valid only for keys in the Default workspace.

*Immediate fix.* Press **Search workspaces** on the error page. It finds the session for you. Waiting does not help, because no automatic redirect takes place.

*Permanent fix.* Replace `default` with the workspace's ID, copied from the Console URL bar or read from a config value stored with the API key. Looking for the workspace in the session response will fail, since the object has no such field. Dropping the workspace from the link fails too, since the Console has no workspace-agnostic session route.

*Checking the session from a terminal.* The `ant` CLI lets you inspect the session without the browser. With the session ID in `$SID`, fetch it, or list sessions with a few chosen fields:

```sh
ant beta:sessions retrieve --session-id "$SID"
ant beta:sessions list --transform '{id,title,status,created_at}' --format jsonl
```

To follow its events live in the shell instead of the Console, stream them:

```sh
ant beta:sessions:events stream --session-id "$SID" --format yaml
```

Session operations such as list and retrieve are inspection calls, usually run by hand from a terminal and not written into application code.